Fewer findings, with more of them real: that is the typical result of a well-structured AI model scan of older code when set beside a rollout of static application security testing (SAST), according to Anthropic. The planning consequence is that engineers need scheduled time to fix what is found. Anthropic states the recommendation as "Budget for remediation" in its guidance "Preparing your security program for AI-accelerated offense."